Another install of an existing Claude Enterprise MCP tunnel has a stricter pass condition than a single test. On such a Docker Compose deployment, a member keeps repeating the test, which is asking Claude to use one of the connector's tools, until this install's own proxy records it. The evidence is a `request completed` line with status `200` or `202` in the log of this install's `mcp-proxy`. Run the check for the new install within 2 minutes of each call:

```bash
docker compose logs --since 2m mcp-proxy | grep "request completed"
```